**Q: I'm writing types for the effort data in the Claude Models API and marked every effort level as nullable. That's what the schema says, right?**

No, just one level is nullable. The `EffortCapability` object in the Claude Models API gives effort (reasoning_effort) capability details. It has a `supported` boolean and one field for each effort level: `low`, `medium`, `high`, `xhigh` and `max`. Every level is a `CapabilitySupport` object, whose `supported` boolean says whether the model supports that level. Of the five, `xhigh` alone is typed as `CapabilitySupport or null`.

An illustrative value, not tied to any particular model:

```json
{
  "supported": true,
  "low": { "supported": true },
  "medium": { "supported": true },
  "high": { "supported": true },
  "xhigh": null,
  "max": { "supported": false }
}
```